A recipe-scaling widget chops every answer from Claude Opus 5.6 at a fixed character count to keep its cards small, and steps end mid-sentence. The effort parameter is a cleaner lever: it controls how many tokens Claude spends on a response, and lower levels give up some capability for faster, cheaper replies. With the Python SDK on the Messages API:

```python
import anthropic

client = anthropic.Anthropic()

response = client.messages.create(
    model="claude-opus-5-6",
    max_tokens=4096,
    messages=[{"role": "user", "content": "Scale this pancake recipe from 4 to 10 servings: 2 eggs, 200 g flour, 300 ml milk."}],
    output_config={"effort": "low"},
)
```

This call goes to `/v1/messages`, and `/v1/messages` with `effort` is the endpoint that the feature's data handling status covers. That usage is eligible for zero data retention (ZDR). The eligibility carries one qualification: restrictions apply to Covered Models.